**Q: We already run an internal plugin marketplace. How would I use it to push a hook to everybody on Claude Desktop on 3P, and is it locked once it's there?**

Put the hook in the plugin's `hooks/` folder or in its manifest. Then add the plugin's marketplace to `allowedPluginMarketplaces` and set `installationPreference` to `"required"`. After Claude Desktop has fetched the marketplace, the hooks run in each session, from the session's first message at the latest.

It isn't fully locked. In a local Code session, a user can still turn these hooks off with `disableAllHooks` in their own Claude Code settings or in a project's. For a hook that users must not be able to disable or change, deliver it in Claude Code managed settings instead.